**MCP Apps in Code sessions: unrestricted on one device, blocked on another**

Two devices running Claude Desktop on third-party (3P) with the same egress allowlist can treat MCP Apps in Code sessions in opposite ways. One configured solely by a local configuration file lets the apps load without the list limiting them, and the list leaves its Code session sandbox off. Any other device lets those apps load from no website. The split arises when `allowedEgressHosts` holds nothing but objects, a form supported from version 20.3155.0, such as `{ "host": "*", "tools": ["WebFetch"] }`. An empty `builtinBrowserAllowedDomains` together with the entry `"none.invalid"` keeps these features closed.